The Claude for Manufacturing `onboarding` skill identifies export files in two stages. Claude first infers what a file is from its headers, and then the user confirms each file. The inference is never to be accepted alone. The skill gives this reason: "A file identified wrong is worse than a file not identified, because it will be joined."